**Seeing every matter at once in the ip-legal plugin**

A private practitioner with many clients needs one view of all matters and of which one is currently active. In Anthropic's claude-for-legal repository, the ip-legal plugin provides that view as a six-column table: Slug, Client, Matter type, Status, Opened and Active. An asterisk (`*`) flags the active matter, and anything under `_archived/*` is listed apart beneath an "Archived" heading. Status is taken from the front-matter or opening lines of each file matching `matters/*/matter.md`. The command that produces this table is:

```
/ip-legal:matter-workspace list
```